# No commit prompt on a large checkout

In a big repository, a Claude Code self-hosted session can finish its turn without the usual request to commit and push, even with `stop-hook-nudge.sh` installed as the Stop hook. One cause is time: the script runs `git status` without `core.fsmonitor`, which may need more than the 10 seconds that the reference settings allow, and a timed-out hook lets the turn end unprompted. Give the hook longer by increasing `timeout` in the Stop hook settings, then restart the runners. Self-hosted environments are a public beta on Team and Enterprise plans.